Staff at a veterinary clinic use an assistant for appointments, vaccinations and billing. Its developer wants Claude to find functions as needed and has blocked out a day to configure that lookup.

On the Claude API, the tool search tool does this job, and switching it on takes one extra entry in the `tools` list of a Messages request. The entry has just a `type` and a `name`. In the Python SDK:

```python
client = anthropic.Anthropic()

response = client.messages.create(
    model="claude-opus-5-6",
    max_tokens=2048,
    messages=[{"role": "user", "content": "Book a checkup for Milo."}],
    tools=[
        {"type": "tool_search_tool_regex_20251119", "name": "tool_search_tool_regex"},
        {
            "name": "book_appointment",
            "description": "Book a clinic appointment for a pet",
            "input_schema": {
                "type": "object",
                "properties": {"pet_name": {"type": "string"}},
                "required": ["pet_name"],
            },
            "defer_loading": True,
        },
    ],
)
```

That entry selects the regex variant; `tool_search_tool_bm25_20251119` is the natural language alternative. Both run on Claude 4.5 and later models. Tools marked with `defer_loading` load only after a search discovers them.